Before the advertising team at a regional bank installs a new add-on for Claude, an IT administrator is asked to look it over. He wants to know who built it and whether anyone has confirmed that the builder is who they claim to be.

The Claude marketplace listing for Windsor.ai for Social Ads answers both questions. The plugin is made by Windsor.ai, and its developer tier is Verified. The marketplace explains the label this way: "Verified plugins come from developers whose identity Anthropic has verified." The statement concerns the identity of the developer, so the administrator can record that Anthropic has verified who Windsor.ai is. The listing also files the plugin under two categories, Marketing and APIs, which he notes in his review alongside the maker's name and the tier.